Mode 3 of the renewal-tracker skill (commercial-legal plugin, Anthropic's claude-for-legal repository) populates the renewal register from connected systems. It applies when MCPs are connected and the register is empty or stale. The skill queries the CLM, the team's contract management system, for all agreements with status "Active" and a renewal date field. It also queries DocuSign for envelopes completed in the last 24 months that carry "subscription", "renewal" or "auto-renew" in their metadata. For each hit, the renewal mechanics are extracted and added to the register.